The aia-generation skill, the AI impact assessment skill in the ai-governance-legal plugin of Anthropic's claude-for-legal repository, names four common ways a use case drifts from company AI policy. If the policy prohibits AI use in the category the use case falls into, the instruction is to stop. If the policy requires human review and the deployment has no human step, the design needs to change. A third case is a disclosure requirement to affected parties with no mechanism built yet. The fourth is a vendor missing from the approved vendor list, which requires a procurement step.